A stockroom lead needs to know where an assistant gets its part descriptions and its count of what sits in each location, lot by lot. At a plant on Infor M3, the Claude for Manufacturing plugin uses three groups of calls. The part master comes from `MMS200MI_SearchItem` and `MMS200MI_GetItmBasic`, matching NetSuite's `item` and `assemblyitem`. The item at a warehouse comes from `MMS200MI_GetItmWhsBasic` and `MMS200MI_GetItmWhsBal`, which supply `Warehouse`, `Location` and `Buyer`. On-hand stock by location and lot comes from `MMS060MI_List`, matching NetSuite's `inventorynumber` and `location`. When she looks for the lot in that last output, the field is `BatchNumber`; the plugin also reads `BalanceIdStatus`, `ApprovedOnHandBalance` and `AllocatedQuantityBasicUom` from it.